An online shop's nightly price-check agent stopped running last week, and nobody noticed for days. A teammate had archived the environment it relied on. The owner wants an alert for that kind of stop, without noise from brief hiccups.

The `deployment.paused` webhook in Claude Managed Agents (beta) fits. It fires when a deployment is paused by request, and also when it is paused automatically because a scheduled run failed with an unrecoverable error. An archived subagent and an archived environment are examples of such errors.

Recoverable failures, including rate limits, don't pause the deployment, so they don't produce this event. The shop subscribes to `deployment.paused` and sends the alert from its handler. Because a deliberate pause triggers the same event, the handler can compare against the shop's own record of requested pauses before paging anyone.